Database administrator Chiara had queued two messages while Claude Code was busy, then spotted a mistake that couldn't wait. She pressed Ctrl+Enter to push everything through, but her terminal treated it as an ordinary Enter.

The action she wanted is `chat:sendNow`, which requires Claude Code v2.1.275 or later. It sends queued messages, together with the current draft, right away. When nothing is running, it submits the draft. In shell mode it only queues the command.

`chat:sendNow` has two default bindings in the `Chat` context (the main chat input area): Ctrl+Enter and Ctrl+X Ctrl+S. Terminals that don't report extended keys deliver `Ctrl+Enter` as plain `Enter`, which explains what Chiara saw. `Ctrl+X Ctrl+S` is the binding that works in any terminal, so she uses that one.